**Q: I maintain a large, tangled codebase, and my main worry with AI-generated changes is collateral damage to things that already work. Is there a Claude model with a good reputation here that isn't slow?**

Claude Sonnet is the one to look at. It combines strong coding ability with fast text generation, and many developers value its ability to make precise edits to complex codebases without breaking existing functionality. Sonnet is the balanced family in Claude's lineup, mixing intelligence, speed and reasonable cost. Claude Opus and Claude Haiku can code as well, since coding is a core capability that all three families share, but the pairing of coding strength and fast generation is what makes Sonnet particularly valuable.